`attributed_list_price`, `estimated_overage_spend` and `currency` are fields on each row of the `data` array that the Claude API's Get Skill Usage endpoint returns. In the example 200 response, all three are JSON strings, unlike count fields such as `invocation_count`, which are numbers:

```json
"attributed_list_price": "attributed_list_price",
"currency": "currency",
"estimated_overage_spend": "estimated_overage_spend"
```

The values above are placeholders. The endpoint, `GET /v1/organizations/analytics/skills`, is available to organizations on a Claude Enterprise plan and needs an API key with the `read:analytics` scope.